An engineer asked to help her company's lawyers is reading two patent charts, one about infringement and one about invalidity, and she notices the same labels in both. The `/claim-chart` skill in Anthropic's litigation-legal plugin defines six mapping labels that apply to either kind of chart:

- `literal`: the claim language reads on the accused feature or the prior-art disclosure
- `literal-construction-dependent`: literal under one construction, fails under another
- `partial`: some of the element is present
- `not-found`: the element is not present
- `needs-evidence`: can't tell from available material
- `construction-dependent`: turns on how a disputed term is construed

A construction is an interpretation of a claim term. The difference between `not-found` and `needs-evidence` matters for her work, because the second means the available material didn't answer the question.